**What a request to list a workspace on a telemetry destination needs**

Two IDs tell the Claude API which workspace goes on which telemetry destination's list, and both travel in the URL path as strings. An ID beginning with `tdst_` picks the destination and fills the `destination_id` slot. An ID beginning with `wrkspc_` picks the workspace being added and fills the `workspace_id` slot. A version string may be sent too, though it is not required, in the `anthropic-version` header. These are the inputs of Add a Telemetry Destination Workspace.